The early-access preview for spend limits extends part of the Anthropic SDKs' `client.beta.organization.spend_limits` endpoints to some Claude Console organizations. Those endpoints normally serve Claude Enterprise organizations, which call them with a scoped key created in claude.ai. Under the preview, a participating Console organization uses its admin credential instead and can set, read, list and delete spend limits on the organization and on its workspaces. Not every Console organization is included.